Students using a university's Android app tap links in the Zoom virtual agent, and the pages show up somewhere other than where Amara, the app's maintainer, intended. She needs to know which parts of her link handling to review.

The Zoom plugin, a partner-built Claude plugin in Anthropic's `knowledge-work-plugins` GitHub repository, addresses this in the Android troubleshooting page of its virtual-agent skill, under "Link Opens in Wrong Context". It gives two instructions.

First, implement both `shouldOverrideUrlLoading` and multi-window behavior. The page asks for the two together, so if Amara's app has only one of them, her next job is to add the other.

Second, distinguish the `_self` and `_blank` paths explicitly. These are the two link targets that the page names, and Amara's code should state what happens for each one instead of sending both through a single undifferentiated route.